**Is copying only the `tool_use` block into history enough?**

*When I rebuild the assistant turn for my next Claude Messages API request, I filter `content` down to the tool call. The other block from `claude-opus-5-6` has no text in it anyway.*

That filter drops something required. During tool use, the `thinking` block from Claude's response has to go back in the `assistant` message of the next request, and empty text does not exempt it. The block looks like this, with a blank `thinking` string and a `signature` value:

```json
{ "type": "thinking", "thinking": "", "signature": "EosnCkYICxIMMb3L" }
```

Use the response's whole `content` array for the assistant message, so the thinking block and the `tool_use` block travel together. The `user` message with your `tool_result` follows it.